**Signed in personally or at work: where a course counts**

A member who enrolls in a Claude Academy course while signed in to a personal account has it counted toward that account, and one signed in to your organization has it counted there. For courses brought from Skilljar, the former course site, the sign-in at the first transfer decides; if any such course counts toward your organization, later Skilljar arrivals can too. When both events happened, the earlier one governs. The Admin API's `GET /v1/organizations/academy/enrollments` shows only enrollments counted toward your organization and held by current members.